A client that interrupts a Claude Managed Agents (beta) session cannot assume its workflow runs are frozen. Once `user.interrupt` is sent, a run may be paused or may still be working, and the run's events do not necessarily reveal the state. Pausing may not stop the clock on the run's lifetime either. A run left paused can therefore finish with `timeout_error`.